Uploaded bank and processor statements give Claude enough to close a small business's books for the month. The close can also run through connectors, which let Claude work with tools the business already uses. Fourteen are supported for this job: Expensify, Google Drive, Gusto, MYOB, NetSuite, PayPal, Intuit QuickBooks, Ramp, Shopify, Square, Stripe, Xero, Zapier, and Zoho Books. Both methods apply to the month-end workflow in Anthropic's Claude for Small Business, which is run as `/close-month`.